The Terraform setup file for Enterprise Frontier Safeguards (EFS) on Claude Platform fixes four settings on the customer-held Amazon S3 bucket. Object ownership is `BucketOwnerEnforced`. The blocks `block_public_acls`, `block_public_policy`, `ignore_public_acls` and `restrict_public_buckets` are all `true`. Versioning status is `Enabled`. Default encryption uses the KMS key that the same file creates:

```hcl
rule {
  bucket_key_enabled = true
  apply_server_side_encryption_by_default {
    sse_algorithm     = "aws:kms"
    kms_master_key_id = aws_kms_key.retention.arn
  }
}
```

Each of these resources is marked `prevent_destroy`, as are the lifecycle configuration, the S3 inventories and the bucket policy.